A software architect is moving an inventory system off a relational database with many joined tables. She must decide how the records should be laid out in their new document store, and she wants to avoid the structural mistakes that later make an application slow.

The `mongodb-schema-design` skill in the MongoDB (Self-Managed MCP) plugin covers MongoDB schema design patterns and anti-patterns, meaning both recommended structures and ones to avoid. Its description names four occasions for using it: designing data models, reviewing schemas, migrating from SQL, and troubleshooting performance issues caused by schema problems. The architect's move from SQL is one of them, and her new layout work is another. She gets `mongodb-schema-design` by adding the MongoDB (Self-Managed MCP) plugin from the Claude marketplace.